**A dead mouse wheel in iTerm2's native splits**

A Mac developer starts tmux with `tmux -CC`, so that iTerm2 shows each pane as a native split. He runs `/tui fullscreen` in Claude Code. The wheel does nothing, and a double-click leaves the terminal in a broken state.

Fullscreen rendering, a research preview, is incompatible with this iTerm2 integration mode. There iTerm2 renders the panes instead of letting tmux draw to the terminal, and the alternate screen buffer and mouse tracking that fullscreen rendering uses don't work correctly. It should not be enabled in `tmux -CC` sessions.

He has two ways forward. `/tui default` switches back to the classic renderer. Or he can run regular tmux inside iTerm2, without `-CC`, where fullscreen rendering works fine.